Five tools are available to Claude when it answers questions from a fleet's live Samsara data. Two have "query" in their names, `describe_query` and `run_query`, and the other three are `samsara_assistant`, `read_reference_card` and `report_agent_experience`. Together they form the tool list shown on the Claude marketplace page for Samsara MCP, the plugin that links Claude to a user's Samsara account.